At a small children's book publisher, an IP paralegal has spotted a craft seller reusing one of the house's illustrations. The publisher dislikes threats and prefers to open a conversation, so he needs a first letter that doesn't read like a lawsuit in waiting. The ip-legal plugin in Anthropic's claude-for-legal repository has a setting for this: the conservative enforcement posture.

With `Default posture:` set to conservative in the practice profile, the cease-desist skill's send mode calls for soft letter framing. The deadline is longer, or there is no hard deadline at all. The letter opens on a "we'd like to discuss" note, and consequence language is muted or absent. The skill applies the posture so that the tone follows the publisher's own stance. He runs `/ip-legal:cease-desist --send`, and a lawyer reviews the resulting draft.